**Q: TypeScript SDK for Claude: can I hand the client a particular key directly?**

Yes. The `Anthropic` constructor in `@anthropic-ai/sdk` takes an options object with an `apiKey` field:

```typescript
import Anthropic from "@anthropic-ai/sdk";

const client = new Anthropic({ apiKey: "your-api-key" });
```

Reserve this form for situations where you must inject one specific key into the client. It is not the everyday pattern. For ordinary local development with the Claude API, call `new Anthropic()` with no arguments and let the SDK find credentials in the environment, through `ANTHROPIC_API_KEY`, `ANTHROPIC_AUTH_TOKEN`, or an `ant auth login` profile. That default keeps the key out of your code, which a literal string passed to `apiKey` does not.